**Adding your own rules to Claude Code's default system prompt**

If you want Claude Code to keep its default system prompt and follow an extra rule as well, such as always using TypeScript, you can attach that rule after the default text at launch. A short instruction fits directly on the command line with `--append-system-prompt`:

```bash
claude --append-system-prompt "Always use TypeScript"
```

Rules kept in a file like `extra-rules.txt` are read in with `--append-system-prompt-file`:

```bash
claude --append-system-prompt-file ./extra-rules.txt
```